Priya runs a logistics dashboard that shows one row per thread of an agent session, and she marks a row red whenever a thread stops running. Some red rows recover on their own and others never do, so dispatchers have stopped trusting the color.

Claude Managed Agents on Amazon Bedrock (beta API) separates these cases with two event types. `session.thread_status_rescheduled` means the thread hit a transient error and is retrying automatically. `session.thread_status_terminated` means the thread has ended and will accept no further input. Priya can show the first as "retrying" and the second as closed.

Both events are emitted on the thread's own stream. For child threads they are also cross-posted to the primary stream, so she sees them there too. List Events can filter for just these two:

```
GET /anthropic/v1/sessions/{session_id}/events?types[]=session.thread_status_rescheduled&types[]=session.thread_status_terminated
```